A status board is more useful when its numbers are current at every visit instead of frozen at build time. Claude Code can publish such a page as an artifact on claude.ai for users on the Pro, Max, Ultra, Team, or Enterprise plan. Version matters: before Claude Code v2.1.209, the published page holds only what the session collected during the build. From v2.1.209 on, the artifact can retrieve data at view time by calling MCP connectors.